Getting, creating, copying, moving, updating and deleting resources are the actions named by six tools in a Claude marketplace plugin: `get_resources`, `create_resource`, `copy_resource`, `move_resource`, `update_resource` and `delete_resource`. Comments have two tools of their own, `get_comments` and `edit_comment`. All eight appear in the tool list of the Whimsical plugin for Claude, which creates and edits diagrams and docs in a Whimsical workspace.